**A placeholder in the server list stops resolving as before**

Helen administers Claude Code for an engineering department. Her managed lists of permitted and blocked MCP (Model Context Protocol) servers contain placeholders, and the values for them were defined in the env section of an ordinary settings file. After a late-July 2026 update, the entries no longer picked up those values.

The cause was a change in Claude Code 2.1.219 (July 24, 2026). That release made `${VAR}` entries in the managed MCP allowlist and denylist resolve from the startup environment and from managed-settings env, instead of from settings-file env.

Helen's fix is to move each variable to one of the two places that are read: the environment that Claude Code starts in, or the env of the managed settings.